The AI use policy at Lucia's arts council says a staff member reviews anything AI produces before it is sent externally. Then she sees a colleague about to send a funder a link to something made in Claude, straight from the organization's account, and wonders whether the account's settings agree with the rule.

Lucia is an Owner, so she opens Organization settings > Artifacts. That page controls sharing of Claude artifacts outside the organization, which covers both email invitations and links. Anthropic's guidance for nonprofits on Team and Enterprise plans doesn't prescribe one value for it. The advice is to set outside sharing to match the organization's human-review rule, so Lucia reads her policy's wording first and then chooses the setting that fits it.